**`opusplan` in Claude Code isn't staying on my pinned Opus model**

*I set `ANTHROPIC_DEFAULT_OPUS_MODEL` and chose `opusplan`. I figured that meant Opus all the way through, but it changes when I leave Plan Mode. Bug?*

That is the intended behavior. `opusplan` draws on two model IDs, and Plan Mode decides which one applies. While Plan Mode is active, Claude Code uses the ID in `ANTHROPIC_DEFAULT_OPUS_MODEL`. When Plan Mode is not active, it uses the ID in `ANTHROPIC_DEFAULT_SONNET_MODEL`. To control both halves, set both environment variables before launching:

```bash
export ANTHROPIC_DEFAULT_OPUS_MODEL="<opus-model-id>"
export ANTHROPIC_DEFAULT_SONNET_MODEL="<sonnet-model-id>"
claude
```

These same two variables also determine what the `opus` and `sonnet` aliases resolve to, so changing them affects those aliases as well as `opusplan`.